Setting up a service for Claude to call from Slack, a developer named Yusuf keeps pressing the test button. His host forwards visitors to another address, the test doesn't go along, and after several quick tries he is told to wait.

This test is the gateway connection check in Claude Tag's Federated agent access. It runs only against an HTTPS host with no path. The console sends two `POST` requests to the address, each with an empty body and a test token. It doesn't follow redirects, and the check can take up to a minute. The console refuses a check that runs many times in quick succession and says how long to wait.

Yusuf should make the gateway's host answer those `POST` requests itself instead of redirecting, wait the time shown, and then give one run a full minute to finish.